**I added my shared tooling folder with `--add-dir`, so Claude Code now treats it as a second project with all its `.claude/` config, right?**

No. In Claude Code, an additional directory widens the area where Claude can read and edit files, and that is its main job. The folder does not become a full configuration root, and most of what sits in its `.claude/` folder is never discovered. A handful of configuration types are loaded as exceptions, including skills, command files and subagents. Those exceptions apply to directories added through the `--add-dir` flag at startup or the `/add-dir` command during a session.

```bash
claude --add-dir ../shared-tooling
```

After this command, expect file access plus those few exceptions, not the folder's complete setup.